**Q: What should one pass of my Python agent loop do so Claude Fable 5.1 batches its tool calls?**

After each request, append the assistant turn to `messages` exactly as returned, thinking blocks included. Break if `stop_reason` isn't `"tool_use"`. Otherwise build `tool_results`, the list of `tool_result` blocks, and send it alone as the user turn. Follow that with a fresh turn-scoped system message, which the API clears once a later user message exists (beta header `mid-conversation-system-clear-at-2026-08-21`).

```python
BATCH_NUDGE = (
    "First privately list what you need next; then request every item "
    "that doesn't depend on another's result in this one response."
)

# Inside the loop, after each request:
messages.append({"role": "assistant", "content": response.content})
if response.stop_reason != "tool_use":
    break
# Run the tools and build tool_results here.
messages.append({"role": "user", "content": tool_results})
messages.append(
    {"role": "system", "content": BATCH_NUDGE, "clear_at": "next_user_message"}
)
```